US dollars are currently the only currency in which a Claude Managed Agents session's spending can be capped, so the currency code to send is `USD`. That code goes in the `currency` field, next to an `amount` given in cents (`"500"` for $5), and the pair forms the `max_list_cost` object. One more field completes the structure: a `type` whose value is always `limit`. Together they make up the `budget` object passed at session creation in the Managed Agents beta, written in Python as `{"type": "limit", "max_list_cost": {"amount": "500", "currency": "USD"}}`.